**Q: I've sat through plenty of courses that left me with nothing but notes. Does AI Fluency for Scientists have me make anything I can keep using afterward?**

It has you build three things. In Claude Academy's AI Fluency for Scientists (beta) course, the first is a workspace where Claude already knows your research, so you can stop explaining it. The second is an agent that finds the new papers in your field and reports to you every week. The third is a five-task benchmark, meaning a repeatable test made of your own tasks, which shows whether a new model is better at your work.